**Two lines of output that clear a Mac worker to start**

A Mac is set up properly for memory stores in Claude Managed Agents self-hosted sandboxes (beta) when `ls -ld /mnt /mnt/memory` reports two things. `/mnt/memory` belongs to the user that the worker runs as, and the `/mnt` entry finishes with `/mnt -> System/Volumes/Data/mnt`. Getting that link to appear doesn't require rebooting the machine. With the `mnt` line saved in `/etc/synthetic.conf`, the link is created by the `-t` option of `apfs.util`:

```bash
sudo /System/Library/Filesystems/apfs.fs/Contents/Resources/apfs.util -t
```